To spread traffic, a ticket-resale chatbot picks a credential at random from a pool for each outgoing call. First turns succeed, while follow-ups fail unpredictably with a 404.

Message threads (beta header `message-threads-2026-08-12`) keep a conversation on the server, and continuing one depends on who sends the request. A continue request returns `thread_not_found` when it comes from a different organization or workspace, or from a different user or service account than the one that created the thread. A thread created with a workspace key (legacy) stays with that key.

The chatbot should choose a credential once per conversation and then use the same workspace and the same API key, user or service account for every request of that thread. On Claude Platform on AWS, each request of a thread must be signed with credentials for the IAM role or IAM user that created it.